**Two retry strings in the Claude Code mods API**

`the session was stopped and nobody has sent input since` and `was removed from the queue before it ran` are the strings that tell a Claude Code mod to keep a call's arguments for a later retry. The first means the call was refused. The second means a prompt or command left the queue without running and was dropped, for example when the user stopped the turn. Refusal handling for calls other than `$.prompt.submit` and `$.command.run` requires v2.1.304 or later. In this JavaScript, `reason` holds text from the result or error:

```javascript
const shouldRetry =
  reason.includes('the session was stopped and nobody has sent input since') ||
  reason.includes('was removed from the queue before it ran')
```